A billing specialist approves a link between a crypto payment and an invoice, the first write fails, and he wants to know what happens to the value adjustment and the NetSuite update he had planned. The tres-invoice-bill-matching skill in the TRES Finance plugin for Claude Code gives Claude one rule for any mutation (a TRES write operation) that errors: surface the error message verbatim and offer to retry. The specialist therefore sees the exact text, such as `Invalid entity_type`.

The skill also says which failure matters most. Of its three mutations in this step, `matchApAr` is the one that actually links the records. If it fails, the rest is moot, which covers both fiat alignment through `setManualFiatValue` and the ERP sync through `syncSpecificTransactions`.